A wedding planner named Devon is tired of acting as a relay. Florists and caterers write to him, and he pastes their messages into his AI assistant by hand. He asks whether the assistant could simply have an address and a number that people contact directly.

Inkbox, a plugin in the Claude marketplace, is built for this. According to its listing, Inkbox gives an AI assistant its own communication identity, made up of an email address, a phone number, SMS and iMessage. That identity is reachable by humans and by other agents alike, so a florist could write to it and so could another company's AI agent. Devon chooses the identity when he connects. The listing adds that the assistant acts only when asked, so incoming messages do not wake the model.